Releases at a payments startup keep slipping, and its product manager is caught between two demands. Sales wants features sooner, while the engineers refuse to lower the bar on quality. She wonders how a bigger financial company framed the same tension.

CRED, a fintech platform in India, faced it directly. Anthropic's customer story says CRED's engineering team needed to accelerate development cycles while maintaining the high quality standards essential for financial services. The team therefore looked for an agentic coding solution, meaning an AI tool to which developers delegate coding tasks. Its requirement was broad: the solution had to streamline processes across the entire software development lifecycle, from solution discovery and design to implementation and testing. The product manager can borrow that scope when she writes her own requirements, listing discovery, design, implementation and testing as stages to cover.